Two engineers disagree about their pull-request review bot on Claude Fable 5.2. One wants the strongest setting available for every review. The other wants faster comments and a smaller bill.

The pattern of gains across effort levels, which set how much the model thinks and how many tokens it uses, helps settle it. Claude Fable 5.2 delivers most of its capability gain at `high`. Stepping from `medium` to `high` raised scores on most of the coding and knowledge-work evaluations that Anthropic tracks, at the price of more tokens and more time. Above `high`, gains are uneven and depend on the task, so always choosing the strongest level has no guaranteed payoff.

The engineers run their own evals at `high` and `medium`. Wherever results hold, perhaps on small documentation changes, they move down to `medium`; the remaining reviews stay at `high`.